**Q: Where should the cache marker go in a tutoring session that gains a turn every minute or so? I want to place it myself in the Claude Messages API instead of using automatic caching.**

Move it forward each turn. On every request, attach `"cache_control": {"type": "ephemeral"}` to the final block of the final message. That marker is an explicit cache breakpoint, and placing it at the end caches the conversation incrementally as it grows. In a Python request, the last message looks like this:

```python
{
    "role": "user",
    "content": [
        {"type": "text", "text": "That makes sense."},
        {
            "type": "text",
            "text": "Give me a harder fractions problem.",
            "cache_control": {"type": "ephemeral"},
        },
    ],
}
```

You don't tell Claude's prompt caching which earlier entry to use. For follow-up messages, the system finds the longest sequence of blocks it cached previously and uses it, so the session keeps its context without the same earlier turns being processed again.